`forBetaMessages()` is the static method on the Anthropic PHP SDK's `MessageAccumulator` that creates an accumulator for Claude API streams coming from `->beta->messages`. An accumulator is the object that builds the final message out of stream events. Its counterpart, `forMessages()`, is for streams that come from `$client->messages`.

```php
use Anthropic\Lib\Streaming\MessageAccumulator;

// stream from ->beta->messages
$accumulator = MessageAccumulator::forBetaMessages();

// stream from $client->messages
$accumulator = MessageAccumulator::forMessages();
```